**The agent keeps reading text that the store never held**

A custom tool overwrote a memory file early in a session, and many tool calls later the sandbox still contains the overwritten text. Syncing alone does not repair it, because the store has no new version of that memory to write over the file. A new version would replace it at the following sync; otherwise it lasts until the worker finishes with the session and removes the directory. The same goes for changes by `bash` or an MCP server in a `read_only` memory store on Claude Managed Agents self-hosted sandboxes (beta).